**Which models get TodoWrite and the Task tools automatically?**

*Thought every Claude model had `TodoWrite` in Claude Code and the Agent SDK. Not true anymore?*

Not for every model. The five task-tracking tools, `TodoWrite`, `TaskCreate`, `TaskGet`, `TaskUpdate` and `TaskList`, come by default only with Claude Opus 4.7, Claude Sonnet 4.6, Claude Haiku 4.5 and models earlier than those. All remaining models go without them until you opt the session in, and a model ID that Claude Code doesn't recognize falls in that group too. This set of defaults holds for Claude Code v2.1.268 and later, and the TypeScript Agent SDK ships that binary starting with v0.3.268. One way to opt in is to set `CLAUDE_CODE_ENABLE_TODO_TOOLS=1` in the SDK's `env` option.